A cardiology fellow planning a blood pressure trial hopes the same participants will also prove that her drug improves quality of life and exercise tolerance. She wonders what her draft protocol can promise about those extra outcomes.

Anthropic's clinical-trial-protocol skill, in the anthropics/life-sciences repository, addresses this in Section 9.2 (Sample Size Determination), written during its Step 4 on operations and statistics. The generated text states that the sample size is powered for the primary efficacy endpoint only. It notes whether the secondary endpoints are expected to have greater, similar or lower effect sizes, and whether power to detect clinically meaningful differences in them may be sufficient or insufficient. It also acknowledges that the study is not formally powered for multiple comparisons across all secondary endpoints. If power is limited, her secondary analyses may be considered exploratory and hypothesis-generating.